A grocery chain's developer moves a product-description tool over to Amazon's cloud. She sets the region and workspace correctly, but her terminal commands keep authenticating the old way.

The Anthropic CLI (`ant` 1.42.0 or later) takes the first credential that matches, and several outrank the Claude Platform on AWS settings. All of them must be absent. She unsets `ANTHROPIC_API_KEY`, `ANTHROPIC_AUTH_TOKEN` and `ANTHROPIC_PROFILE`, and leaves `--profile` off her commands. She also sets no Workload Identity Federation variables and none of `ANTHROPIC_GOOGLE_CLOUD_PROJECT`, `ANTHROPIC_GOOGLE_CLOUD_WORKSPACE_ID` or `ANTHROPIC_GOOGLE_CLOUD_LOCATION`.

```sh
unset ANTHROPIC_API_KEY ANTHROPIC_AUTH_TOKEN ANTHROPIC_PROFILE
unset ANTHROPIC_GOOGLE_CLOUD_PROJECT ANTHROPIC_GOOGLE_CLOUD_WORKSPACE_ID ANTHROPIC_GOOGLE_CLOUD_LOCATION
ant auth status
```

The last command confirms whether AWS is now the active credential. The variables must be unset, because an empty `ANTHROPIC_API_KEY=""` still wins its slot.